On Friday, a software architect left a Claude Code conversation in plan mode, one of Claude Code's permission modes, while sketching a database redesign. On Monday he resumes it in the VS Code extension and wants to carry on planning.

With Claude Code v2.1.246 or later, resuming a conversation that ended in plan mode restores plan mode. The VS Code extension has exceptions: in some configurations, such as when `claudeCode.claudeProcessWrapper` is configured or `permissions.denyInsteadOfPrompting` is on, plan mode returns only if he switched to it in extension version 2.1.335 or later.

He should therefore check the permission mode after resuming. If plan mode is off and he wants to keep planning, he switches the permission mode to **Plan** before he sends his next message.